Wrong prices are appearing on a used-bookstore network's listings, and the owner wants the repricing agent cut off now. The agent runs in a self-hosted Claude Managed Agents deployment and reaches the listings MCP server with tokens from a Keycloak realm, which accepts the grants the deployment signs.

In that realm each agent and subagent has its own user. To stop an agent, the deployment's operator names the users, and the Keycloak administrator disables each one.

The owner should expect a possible delay. A token that was already issued can work for 5 more minutes, unless the MCP server introspects it each time. An MCP server that introspects tokens needs a second client in the realm, with **Client authentication** on and **Standard Token Exchange** off, and each client scope needs a second **Audience** mapper with that client in **Included Client Audience**.